**Q: Claude Desktop won't open my SSH session and says "Host key changed or not trusted". What is it complaining about?**

Claude Desktop refused the host key, which is the key that a machine presents to identify itself when an SSH connection opens. You can see this refusal under several wordings, and all of them mean the same thing:

- `Host key changed or not trusted`
- `Host key changed`
- `<host>’s host key is not trusted`
- `<host>’s host key has changed`
- `SSH host key verification failed`
- `Host denied (verification failed)`

In your message, `<host>` is replaced by the machine's name. Check the key before you connect again. If Desktop offers a **Review new key** button, a command or a setting, start there. If it offers none of those, check the key with `ssh` in a terminal on your computer.